Update, for an environment in Claude Managed Agents (beta), uses the `POST` method on the environment's own path. The environment is a reusable configuration template for containers, and an update changes what new containers receive. Existing sessions are left out: each one keeps the original config.

```
POST /v1/environments/{id}
```

A session that needs the revised settings therefore cannot get them by having its environment edited after it already exists.